Suppose a team turns off the visible reasoning in its Claude API chat product and expects next month's costs to drop. They will not drop for that reason. Claude's full thinking, the work it does before answering, is what gets billed, and showing less of it does not shrink the amount charged. The setting the team changed is the thinking `display` setting, and the full thinking is paid for with any of its values.